**Q: My hook matcher says `read_file`, which is the tool my filesystem MCP server provides. Is that how Claude Code names it?**

MCP tools follow a different naming convention from built-in tools. Claude Code names them `mcp__<server>__<tool>`, where `<server>` is the MCP server name and `<tool>` is the tool it provides. Yours is `mcp__filesystem__read_file`, and a GitHub server's search tool is `mcp__github__search_repositories`.

Tools from a server bundled in a plugin are an exception: they use a scoped server segment, as in `mcp__plugin_my-plugin_db__query`.

A regular expression in the matcher covers many tools at once. The pattern `mcp__github__.*` targets every tool from the `github` server, while `mcp__.*__write.*` matches across servers. These patterns belong on events that filter by tool name, such as `PreToolUse` and `PostToolUse`.